# Decision guide: what to send on the next refresh

This guide is for apps that use signing in with Claude, a Beta Service, and hold a refresh token. It answers three questions that arise before a refresh request goes out.

## Which rules apply?

Anthropic describes refresh behavior in OAuth endpoints and parameters and in Refresh the OAuth tokens, but those rules concern billing connections only. For a sign-in, a separate set of rules takes their place, and the tables below follow it.

## Which token, and when?

| Result of the last attempt | Next move |
| --- | --- |
| Response with a new `refresh_token` | Store it and use it from now on |
| No response | Resend the same `refresh_token` |
| 429 | Resend the same token, waiting at least the `retry-after` time if the header is present |
| 5xx | Same as for a 429 |
| `invalid_grant` on a retry | The earlier request completed; sign the person in again |

## Which `scope`?

| Goal | What to send |
| --- | --- |
| Fewer scopes than the person approved | A `scope` that lists the subset |
| All approved scopes that are still on for the app | No `scope` at all |
| The full set again after a narrower refresh | No `scope` at all |
| A scope that the person never approved | Don't put it in a refresh |

Consider a person who approved `openid email offline_access`. A refresh may drop `email`, but it may not add `profile`. If that narrowed request times out, the app repeats it with the token that it already had. On a later refresh that omits `scope`, `email` is granted again, provided that the scope is still turned on for the app.